`/v1/sessions/{session_id}` is the path that addresses one session in the beta Sessions API on the Claude platform, with `{session_id}` replaced by that session's identifier. Three operations share it. `GET` is Get Session and retrieves the session, `POST` is Update Session and changes it, and `DELETE` is Delete Session and removes it.

```
GET    /v1/sessions/{session_id}
POST   /v1/sessions/{session_id}
DELETE /v1/sessions/{session_id}
```